**What limits what a Claude Code cloud scheduled task can touch?**

Three choices that you make set its reach. The first is the set of repositories you select for the task. The second is the cloud environment, specifically its network access and its variables. The third is the list of connectors you include. Because the task, formerly called a routine, runs autonomously as a full Claude Code cloud session, narrow each of the three to what the job requires. A weekly docs check, for instance, should get only the repositories it reads and updates, and no connector it never calls. These tasks are in research preview, including on Enterprise plans.